**Setting up a role for senior administrators**

Nkechi, a security administrator at a shipping firm, has been asked to build one role that gives three senior IT staff everything an Owner can administer in Claude Enterprise. She isn't an Owner herself and wonders whether she is allowed.

She is, if her custom role has Identity & Access set to "Can manage." Owners and Primary Owners can do it too. The setting is Owner access (beta), which grants a custom role all of an Owner's admin permissions, though not a Primary Owner's.

1. Go to Organization settings > Roles.
2. Open the role to edit, or click "Add role" to create one.
3. On the Permissions tab, turn on Owner access.
4. Click "Save role."

The three staff members receive it only if their role is set to "Custom" and they are in a group assigned to this role.